A branch sales manager notices that his loan officers spend each morning clicking through screen after screen of their nCino Mortgage pipeline to see where files stand. He asks whether that routine could be done by typing plain requests. nCino Mortgage LO MCP, a plugin in the Claude marketplace, is aimed at this. According to its listing, loan officers can do the following through conversation with Claude instead of clicking through the pipeline:

- search and triage loans
- check loan status and detail
- reassign loans
- update borrowers
- check verification status

An officer on his team could ask Claude to find a particular loan, check its status and its verification status, and then reassign it, all within one conversation.